**Q: Do I have to write example answers for my Claude prompt by hand? I've already run a prompt evaluation and have the HTML report with scores, if that's any use.**

That report is a good source of examples. A prompt evaluation report lists each test case with its criteria, Claude's output and a score. In a meal plan evaluation, for instance, one row might score 10 and another 8.

Look for the highest-scoring outputs. Find the ones that scored 10, or the highest score available if nothing reached 10, and copy those input/output pairs into your prompt as examples. Wrap the input in `<sample_input>` tags and the output in `<ideal_output>` tags. These pairs help Claude understand what "perfect" looks like for your specific task.